**A conversation about what to send a Claude Managed Agents session**

Two engineers are planning a migration assistant on Claude Managed Agents, which is in beta (header `managed-agents-2026-04-01`). The customer's handoff folder is a mixture, and the newer engineer wonders how much of it has to be converted before being mounted in the session's sandbox.

"There's a Rust service and some TypeScript tooling," she says. "Does the agent only take Python?"

Her colleague answers that `.rs` and `.ts` are both supported source code types, as are `.py`, `.js` and `.go`, and that other languages are covered as well.

"Then the exports: two `.xml` dumps, a `.csv`, and a README."

Those need no conversion either, he says. Data files in `.csv`, `.json`, `.xml` and `.yaml` are supported, and so are documents in `.txt` and `.md`.

She points to `legacy.tar.gz`. "Should I unpack this locally and upload each piece?"

He explains that the agent can extract archives such as `.tar.gz` and `.zip` using bash, so the archive can be mounted whole. He adds that a session supports a maximum of 500 files, which is worth remembering before mounting pieces one at a time.

"Last one. A compiled binary, and a file with an extension I've never seen."

Binary files can be processed by the agent with appropriate tools, he replies. As for the unknown extension, the rule is that the agent can work with any file type. The five categories they just went through are examples, so a file outside them is not excluded.